BrowserStack is a plugin listed in the Claude marketplace under the listing name mcp-browserstack-com. Its one-line description reads "Plan, run, debug, and fix tests across web and mobile." The four verbs in that line cover the stages of testing work, from planning through to fixes, and the scope takes in both web and mobile testing.